**Q: Could someone show working Python for giving Claude both web search and web fetch? I keep mixing up `type` and `name` in the tool entries.**

With the Anthropic Python SDK, pass both tools in the `tools` list of a Messages API call. The `type` holds the versioned identifier, such as `web_fetch_20250910`, and the `name` is the plain `web_search` or `web_fetch`.

```python
client = anthropic.Anthropic()

response = client.messages.create(
    model="claude-opus-5-6",
    max_tokens=4096,
    messages=[
        {
            "role": "user",
            "content": "Find recent articles about solar sails and analyze the most relevant one",
        }
    ],
    tools=[
        {"type": "web_search_20250305", "name": "web_search", "max_uses": 3},
        {
            "type": "web_fetch_20250910",
            "name": "web_fetch",
            "max_uses": 5,
            "citations": {"enabled": True},
        },
    ],
)
print(response)
```

Each tool carries its own `max_uses`, here three for search and five for fetch. The `citations` setting sits on the fetch entry and uses Python's `True`.